A Connector Request Block can remain on a directory connector whose request is already `approved` and whose Connector the Claude Enterprise organization still has. One way to clear it is to approve again: nothing gets enabled, and only the block is removed. This works because the beta Approve Connector Request endpoint accepts calls in two states, `pending` and `approved`.